**Three jobs, three kinds of credential**

Claude Platform does not use one credential for everything. An organization is divided into workspaces, and the right credential depends on whether a job happens inside a workspace, acts on the organization, or concerns MCP tunnels.

The first job is ordinary API work. Such a request executes in one workspace and sees nothing outside it. On the Claude API, the Developer API key settles which workspace that is, according to the key's type and its scope. Claude Platform on AWS and Claude Models on Google Cloud (Anthropic managed) don't use those key types, and there the workspace is named in the request.

The second job is administration: creating, listing and archiving workspaces, and managing who belongs to them. Workspaces and organization members sit at the organization level, so code handles them through the Admin API, and these calls are the standard example of requests that don't run in a single workspace. Any of the following authenticates them:

1. A Console Admin API key.
2. An access token that has the `org:admin` scope.
3. A personal key or service account key whose scope is the organization, acting with the permissions of its user or service account.

A key confined to one workspace is not accepted, and that covers workspace keys. On the two cloud platforms named above, Admin API calls go to the platform's base URL with the platform's credentials.

The third job is managing MCP tunnels, where API keys have no part. The credential is an access token with `workspace:manage_tunnels`, obtained by way of Workload Identity Federation. A tunnel is created in a workspace, while the cap of 10 active tunnels belongs to the organization as a whole.